Deciding between two conflicting values in an inquiry is the estimator's job, and the resulting quote, produced by the downstream `quote-build` skill, is priced against one value with the other named explicitly. A later date, a stricter figure or a more official-looking document does not justify settling the conflict quietly at intake. The rule, worded "Never silently pick one", is an instruction to Claude in the customer-inquiry-intake skill of Anthropic's Claude for Manufacturing plugin.